An independent bookstore's inventory assistant uses Claude Platform's tool search tool with `claude-sonnet-5-6`, so that Claude finds tools on demand. The developer has started copying every parameter's wording into each tool's top-level description, assuming that only this text can be found.

That copying is unnecessary. The search covers four fields of each tool in the catalog: its name, its description, its argument names and its argument descriptions. With the regex variant, `tool_search_tool_regex_20251119`, a pattern such as `isbn` can match the tool below through its argument alone:

```json
{
  "name": "check_stock",
  "description": "Report how many copies are on hand",
  "input_schema": {
    "type": "object",
    "properties": {"isbn": {"type": "string"}},
    "required": ["isbn"]
  },
  "defer_loading": true
}
```

Here `defer_loading: true` keeps the definition out of Claude's context until a search discovers it. Tool search works on Claude 4.5 and later models.